Which string should identify the model in a Claude API request? The recommended answer is the model's alias, a short ID with no date in it, such as `claude-sonnet-5-6` for Claude Sonnet 5.6. For 17 of the 18 current recommended models, the alias is the only listed identifier, so appending a date to it would mean inventing an ID, and incorrect IDs produce API errors. Claude Haiku 4.5 is the exception that also has a dated full ID, `claude-haiku-4-5-20251001`, and its alias `claude-haiku-4-5` is still the form to use.